# Decision Guide: Streaming, Archiving and the Agent Type for Bedrock Session Threads

This guide matches three needs to the right part of the beta Managed Agents API for Amazon Bedrock. It assumes that the session's identifier, `{session_id}`, and the thread's identifier, `{thread_id}`, are already known.

**If the goal is to stream a thread's events,** use Stream Session Thread Events. It is a GET request whose path ends in `/stream`.

```http
GET /anthropic/v1/sessions/{session_id}/threads/{thread_id}/stream
```

The code that consumes the stream has to recognize two event types for built-in tools. When a built-in tool call produces a result, that result can come through as `agent.tool_result` or as `user.tool_result`, so both need handling.

**If the goal is to archive a thread,** use Archive Session Thread. The method changes here: archiving is sent as POST, to a path that ends in `/archive`.

```http
POST /anthropic/v1/sessions/{session_id}/threads/{thread_id}/archive
```

**If the goal is to name the type for the agent behind a thread,** look to `BetaManagedAgentsBedrockSessionThreadAgentEntry`. It stands for the resolved agent a `session_thread` runs, and it is defined as equal to `BetaManagedAgentsBedrockSessionThreadAgent`.

| Need | What to use |
|---|---|
| Stream the thread's events | GET, path ending in `/stream` |
| Archive the thread | POST, path ending in `/archive` |
| Type for the thread's resolved agent | `BetaManagedAgentsBedrockSessionThreadAgentEntry` |